**Skills missing after moving Claude Desktop from our cloud provider to Claude Enterprise. I'm the admin. Fix?**

Turn on the skills settings for your organization. Skills aren't among the automatically migrated items: they, and plugins that users uploaded, migrate only after the administrator turns those settings on. If a particular skill is still absent, check whether it falls into a group that doesn't migrate. That covers skills with plugin components, skills with an unreadable header, and skills over about 10 MB or 200 files. Uploaded skills go to the user's Claude account. Plugins that users didn't upload aren't migrated either, and have to be set up again.